Streaming a Claude response in TypeScript delivers events piece by piece, yet an application often also needs the whole message and its token count. Both are obtainable from the same stream object that `client.messages.stream` created: once the events have been iterated, await `stream.finalMessage()` and read `usage.output_tokens` from the result.

```typescript
const stream = client.messages.stream({
  model: "claude-opus-5-6",
  max_tokens: 64000,
  messages: [{ role: "user", content: "Write a story" }],
});

for await (const event of stream) {
  if (event.type === "content_block_delta" && event.delta.type === "text_delta") {
    process.stdout.write(event.delta.text);
  }
}

const finalMessage = await stream.finalMessage();
console.log(finalMessage.usage.output_tokens);
```